The digest skill belongs to the Enterprise Search plugin in Anthropic's GitHub repository anthropics/knowledge-work-plugins, where it is defined in `enterprise-search/skills/digest/SKILL.md`. It instructs Claude to scan recent activity across every source the user has connected, such as chat, email and cloud storage, and to generate a structured digest that highlights what matters. The digest can cover a day or a week. Enterprise Search itself is designed primarily for Cowork, Anthropic's agentic desktop application, and also works in Claude Code.